Fatima, a research software engineer, is converting her lab's simulation code to a new language with parallel agents. Halfway through a batch, the working directory is full of new files that git doesn't track yet, and she asks which single command could do the most damage at that moment.

According to the Claude Code Migration Kit, the answer is `git clean`. The kit's `settings.json` denies mutating git commands in general, but `git clean` is denied "with special prejudice." Translated outputs are untracked files until the batch commit, so the kit calls it the single most destructive command for a fan-out, meaning a run in which many agents work in parallel.

The untracked files Fatima sees are the batch's translations. When she adapts the deny list in `.claude/settings.json` to her project, she keeps the `git clean` rule in place for the agent loops.